Someone who wants to contribute to the Model Context Protocol (MCP), an open source project that accepts community help, first has to know which repository holds the thing they care about. An SDK or a tool is found in its own separate repository under the `modelcontextprotocol` organization on GitHub. The protocol's specification text, its docs and its Specification Enhancement Proposals (SEPs) all sit together in one place, known as the specification repository: github.com/modelcontextprotocol/modelcontextprotocol.